**Must I write a cursor loop just to read one conversation?**

*I already built one for List chats and would like to skip it for messages if possible.*

You can skip it. Get chat messages in the Compliance API (Claude Enterprise) returns the chat's whole message set in one response when `limit` is left out. Paging is an option for very long chats: pass `limit`, `after_id` or `before_id`, and follow the `has_more`, `first_id` and `last_id` fields in the response.

```bash
curl --fail-with-body -sS -G \
  "https://api.anthropic.com/v1/compliance/apps/chats/claude_chat_01H5CWunD7RpVJ5bHa8RCkja/messages" \
  -H "x-api-key: $ANTHROPIC_COMPLIANCE_ACCESS_KEY" \
  -H "anthropic-version: 2026-10-21" \
  --data-urlencode "limit=100"
```

Drop the `limit` parameter to get every message at once. The Compliance Access Key needs the `read:compliance_user_data` scope.